**`0.875rem` appears twice in Button CSS**

Button CSS, the style block for the Claude button in Claude Platform OAuth (beta), contains `0.875rem` in the `font` shorthand and again on the next line:

```css
font: 500 0.875rem/1.4286 ui-sans-serif, system-ui, -apple-system, "Segoe UI",
  Roboto, "Helvetica Neue", Arial, sans-serif;
font-size: 0.875rem;
```

Only the second one, the `font-size` line, is edited to resize the button. The size inside `font` is left alone. Every dimension follows the new font size, with the border and the focus outline as the two exceptions.